**What are my options for handing Claude a file I don't trust?**

*New to the Claude API. I get that it belongs in a tool result, but how does it get there?*

There are two routes. You can tell Claude to read the file with a tool, keeping the file's text out of that instruction. Or your harness can write the call itself, following the next user message:

1. Append an `assistant` message holding a `tool_use` block for a file-reading tool that you've declared.
2. Directly after it, append a `user` message whose `tool_result` contains the file and has a `tool_use_id` equal to that block's `id`.

Don't remove either message later. When the file changes, append another pair under a fresh `id` and leave the older pairs as they are.